**Q: Do I have to open an inbound endpoint for a webhook to run the MongoDB cookbook's Docker sandbox?**

No endpoint is needed. The self-hosted sandbox of the MongoDB Atlas cookbook for Claude Managed Agents has no webhook at all. The host runs `ant beta:worker poll`, which long-polls the environment directly to pick up work, so nothing has to be exposed to the internet. This sets it apart from the webhook-started providers among the self-hosted sandbox demos in the claude-quickstarts repository, found under `managed-agents/self-hosted-sandboxes`.